`claude-fable-5-2` reads the thinking blocks (earlier reasoning) of `claude-opus-5-5`, so a conversation moved onto it keeps that reasoning. Claude Opus 5.5 can't do the same in return. On a move from Claude Fable 5.2 to Claude Opus 5.5, the API removes the blocks before the model receives them and doesn't bill for them. The request succeeds, text and tool calls are kept, and the first turn after the switch has higher cost and latency.